**Listed agents and retired models**

A listed agent in Claude Managed Agents (beta) is an agent that another agent includes in its list. When the listed agent uses a retired model, creating a session with the agent that lists it returns a 400 error. The repair takes two updates in order: first update the listed agent, then update the listing agent so that its list references the new version.